Would packing twice as many reviews into each request be a pure saving? The operator of a campground booking site wonders this while tuning a Python job that sends groups of camper reviews to `claude-haiku-4-5-20251001` through the Claude API.

The job uses batched content moderation, in which multiple messages share one prompt and Claude assesses which should be moderated. Batch size involves a trade-off. Larger batches can lower costs, but they might also lead to a slight decrease in quality. The optimal size depends on the specific need, and finding it might take some experimentation.

For the campground site, that means running the same reviews at several batch sizes and comparing both spending and results, using metrics such as precision and recall. As batches grow, the `max_tokens` parameter might also need to increase to accommodate longer responses.